A browser opens on the identity provider's sign-in page, and afterward the `ant` CLI has a profile called `cma-server`. That sequence is what a developer sees when logging in from a terminal to a self-hosted Claude Managed Agents server that uses single sign-on. Every developer triggers it personally, working from the top directory of the extracted archive. For a server at `https://cma.example.com`, the command is `./cma-server-admin login https://cma.example.com`.